Grace administers Claude Code for an engineering department. She kept the managed settings file as a link pointing to a shared configuration directory elsewhere. Meanwhile, a developer complained that the sandbox read paths and domains he had allowed for himself did nothing, and he could not find out why.

Two warnings added in Claude Code 2.1.290 (October 5, 2026) make these situations visible. One appears when a managed settings file is a link to a file outside the managed settings folder, which is exactly Grace's arrangement. The other appears in /status and in doctor when managed settings ignore user-configured sandbox allowRead paths or allowed domains.

Grace now knows what the link warning refers to. The developer, on 2.1.290 or later, can run /status or doctor and see whether managed settings are ignoring his entries, then take the matter to Grace.